**Blockchain tools, coding patterns and account signup for Solana**

Live blockchain tools, expert coding patterns and autonomous account signup are the three offerings that one Claude marketplace listing names for people building on Solana, a blockchain. All three are claims made by the listing itself, found at claude.com/marketplace/plugins/helius. The plugin that the listing credits with providing them is Helius.